**In the browser or in code? Comparing routes for two project tag jobs**

Project tags classify Claude Enterprise usage and cost by labels on claude.ai projects. Each label has a tag key (a category such as `cost_code`) and a value (such as `CC-2075`). Loading values and reading totals can each be done by a person in claude.ai or by software.

| Job | In claude.ai | From your own systems |
|---|---|---|
| Put values on a tag key's list | An organization owner imports a CSV file from the tags page, `https://claude.ai/admin-settings/tags` | The beta Admin API adds one value per request |
| See usage and cost | Spend by project or tag page under **Organization settings**, `https://claude.ai/admin-settings/usage/projects`, grouped by a tag key | Reports of usage and cost by project and project tag |

**Loading values.** The CSV import suits a long list that arrives all at once. The API suits codes that turn up one at a time, as in this Python SDK call:

```python
client = anthropic.Anthropic()

client.beta.organization.apps.project_tag_keys.values.create(
    "tkey_011CApj74oBi3YEPAowfXi4W",
    value="CC-2075",
)
```

You need to add a value only when the tag key is restricted to listed values and yours is missing. On either route, tag key names and values become visible to everyone in the organization, which rules out sensitive content.

**Reading totals.** The spend page gives a figure for each value once you choose the tag key to group by. Pulling the data into your own systems is the choice when another tool needs the numbers. When you compare the two, mind their scope: the page already counts tags on chats and sessions, and your own reports can be set up to include those tags too.